**How to trace where Claude has access to a repository in Slack**

Access such as a repository or a connector is grouped into a Claude Tag Bundle, a named set of access. These steps follow one Bundle with the Python SDK and the Claude Tag API (beta, for Claude Enterprise organizations only), then cover what the API omits. They need an Enterprise Admin API key in `ANTHROPIC_API_KEY` with the `read:claude_tag` scope.

1. List the Bundle's targets, which are its attachments to channels and workspaces. A workspace target also covers that workspace's channels.

```python
import anthropic

client = anthropic.Anthropic()

targets = client.beta.organization.claude_tag.bundles.targets.list(
    "capp_011CZkZjLP1cWxj5EtMmdgbq"
)

for target in targets:
    print(f"{target.id}: {target.type}")
```

2. Open claude.ai and look for other attachments. Targets show nothing beyond channels and workspaces, so a Bundle attached to the Slack defaults (the organization-wide values set in claude.ai) or to a rule that covers many channels has to be found there.

3. Allow for Bundles that List Bundles never returned. Bundles that Claude Tag manages, including one that it creates for a channel, are left out of the API, so a loop over listed Bundles skips them.

4. If the organization connected a Slack Enterprise Grid, check claude.ai for Grid workspaces that aren't set up. The API's workspace list doesn't include them.

5. Review any channel that is shared with another workspace. Sharing changes which Bundles apply in that channel, so matching `slch_` and `slws_` IDs to targets may not settle what access Claude has there.

An empty result in step 1 means only that the API shows no channel or workspace attachment for that Bundle.